**The Claude API tool use workflow in five steps**

The tool use workflow is the sequence by which Claude gets information from a function that the developer runs. It has five steps:

1. The user asks a question that requires tool use.
2. Claude responds with a tool use block, which requests the tool call.
3. The developer executes the requested tool function.
4. The developer sends a follow-up request containing the tool result.
5. Claude provides a final answer using the tool output.